**`agent.model` and `agent.tools` in the Archive Session Thread response**

`agent.model` and `agent.tools` describe the model configuration and tools of a thread's agent in the response of Archive Session Thread (Claude API, Managed Agents beta). In the example, `model` is an object with `id`, `effort`, `speed` and also `inference_geo`. A `tools` entry of type `agent_toolset_20260401` has `configs` and a `default_config`. This excerpt omits `inference_geo`:

```json
{
  "model": {"id": "claude-opus-5-5", "effort": {"type": "low"}, "speed": "standard"},
  "tools": [
    {
      "configs": [],
      "default_config": {"enabled": true, "permission_policy": {"type": "always_ask"}},
      "type": "agent_toolset_20260401"
    }
  ]
}
```